# How to retrieve one RBAC Role from the Claude API with curl

The Claude API has an endpoint named Get RBAC Role that fetches a single role when you know its ID. RBAC stands for role-based access control. The request is `GET /v1/organizations/rbac_roles/{rbac_role_id}`.

**Step 1: Confirm that your organization qualifies.** The endpoint belongs to the RBAC Roles API, and only Claude Enterprise organizations can use that API. If your organization is of another kind, this procedure does not apply to it.

**Step 2: Have the role's ID ready.** There is one path parameter, `rbac_role_id`. It is a string that holds the ID of the RBAC Role you want, and it forms the last segment of the URL. Store it in a shell variable named `RBAC_ROLE_ID`, and store your API key in `ANTHROPIC_API_KEY`.

**Step 3: Send the request.**

```bash
curl https://api.anthropic.com/v1/organizations/rbac_roles/$RBAC_ROLE_ID \
    -H 'anthropic-version: 2026-10-21' \
    -H "Authorization: Bearer $ANTHROPIC_API_KEY"
```

Two headers travel with this call. The `Authorization` header carries the API key as a Bearer token, meaning that the word `Bearer` comes first and the key follows it. The `anthropic-version` header is a string that this endpoint treats as optional, and the command above sets it to `2026-10-21`.

**Step 4: Repeat for other roles.** Each call retrieves the one role named in the path. To look up a different role, change `RBAC_ROLE_ID` and run the same command again.